**A permanent removal on the Permissions tab**

Before you clean up scopes on a Linked billing app (beta) in the Claude Console, check whether the **Permissions** tab shows a deprecated billing scope in addition to the others. Taking that scope off the OAuth app is permanent, with no way to reverse it. Its name resembles `billing:attribution`, so read it carefully: the deprecated one is `org:billing_attribution`.